Sending a newsletter to a full subscriber list takes several minutes and can't be undone. A developer at an email marketing startup lets Claude trigger it and worries about subscribers getting the same issue twice.

The send is a good fit for async tools on the Claude Messages API: answer the call with a `tool_result` whose `status` is `"running"`, then deliver the outcome later as a late result with the same `tool_use_id`. The worry is justified, though. In rare cases, Claude calls the same tool again and doesn't use the late result.

When a second run would cost money or change something, make a repeat call safe in the tool's own code. If the campaign is already being sent, return the job that's running. If it has finished, return its stored result. Don't start the work again in either case.